**Briefing: Anthropic's five research and client coverage agents**

Among the pre-built finance agent reference architectures that Anthropic has shipped, five serve research and client coverage. Each is a template bundling the skills, tools, and data connections for one workflow. This briefing lists what each of the five does.

**Pitch builder** supports client meetings. It creates target lists, runs comparables, and drafts the pitchbooks used in those meetings.

**Meeting preparer** works ahead of calls. Its job is to assemble briefs on clients and on counterparties.

**Earnings reviewer** reads transcripts and filings. It also updates models and flags changes that are relevant to the thesis.

**Model builder** both builds financial models and maintains them. It draws on three kinds of input: filings, data feeds, and analyst inputs.

**Market researcher** tracks developments in sectors and at issuers. It synthesizes news, filings, and broker research, and it flags items for credit and risk review.

Several of the roles overlap in their materials. Filings are an input for three of them: Earnings reviewer, Model builder, and Market researcher. Two of them touch models, with Model builder building and maintaining them and Earnings reviewer updating them. Two raise flags, though for different purposes: Earnings reviewer flags thesis-relevant changes, while Market researcher flags items for credit and risk review. Pitch builder and Meeting preparer are the pair tied to client contact, the first producing pitchbooks for meetings and the second producing briefs before calls.